**A new create request with no 404 before it**

With server-side fallback on the Claude API, a model other than the requested one can answer a turn of a message thread (beta), and that response's `id` can't be continued. The SDK thread helper doesn't try a continue request and let it fail with a 404. It retains the answer and, on the following turn, opens another thread by sending the entire conversation, leaving your `model` and `fallbacks` unchanged. The helper recognizes this case by looking in `usage.iterations` for an entry called `fallback_message`.